# Worked example: checking a member's role in a Workspace

An administrator wants to see which role a colleague holds in a Workspace. The Claude API endpoint for this is List Workspace Members, which returns the members of a single Workspace through `GET /v1/organizations/workspaces/{workspace_id}/members`.

**The request.** With the Workspace ID in `WORKSPACE_ID` and the API key in `ANTHROPIC_API_KEY`, the administrator runs:

```bash
curl https://api.anthropic.com/v1/organizations/workspaces/$WORKSPACE_ID/members \
    -H 'anthropic-version: 2026-10-21' \
    -H "Authorization: Bearer $ANTHROPIC_API_KEY"
```

Two headers go along. `Authorization` carries the API key after the word `Bearer`. `anthropic-version` is an optional string header for this endpoint, set here to `2026-10-21`.

**The response.** A successful call returns status 200 with a body of this shape, in which `first_id` and `last_id` show placeholder values:

```json
{
  "data": [
    {
      "type": "workspace_member",
      "user_id": "user_01WxYzAbCdEfGhJkMnPqRsTu",
      "workspace_id": "wrkspc_01AbCdEfGhJkLmNpQrStUvWx",
      "workspace_role": "workspace_admin"
    }
  ],
  "first_id": "first_id",
  "has_more": true,
  "last_id": "last_id"
}
```

**Reading the entry.** `type` labels the object as `"workspace_member"`. `user_id` names the user, and `workspace_id` names the Workspace the entry belongs to. The field the administrator came for is `workspace_role`, whose value in this entry is `workspace_admin`.

**The result.** If the colleague's user ID is `user_01WxYzAbCdEfGhJkMnPqRsTu`, the role is `workspace_admin` in Workspace `wrkspc_01AbCdEfGhJkLmNpQrStUvWx`. For a different user ID, the search goes on, because `has_more` is `true` and more members remain to be fetched.